**The Managed Agents agent object is flat, with `name`, `model`, `system` and `tools` side by side. So `inference_geo` goes beside them, like in my old Messages API calls, right?**

The agent object is flat, but `inference_geo` is not one of its top-level fields. This setting, which pins the geography serving model requests, is a top-level request parameter only on the Messages API. In Claude Managed Agents it is always nested inside `model`, so `model` has to be an object rather than a bare string:

```json
{
  "name": "report-writer",
  "model": {"id": "claude-opus-5-6", "inference_geo": "us"}
}
```

When migrating code, move the value into that object. The accepted values are `"us"` and `"global"`, and a model without support for geographic inference pinning returns a 400.